Covered Models is Anthropic's term for the models that require data retention. A company approved through a software vendor's link can receive the data retention exemption, under which those models run on the vendor's Legacy zero data retention (Legacy ZDR) for requests sent through that vendor's product. It extends to the company's internal use only. The vendor must have Legacy ZDR and must have completed its own steps with Anthropic. Cyber Verification Program requests stay outside the exemption.